`ip_allowlist_changes_disabled` is an error code in the Claude API's beta organization IP Allowlist API. The Replace IP Allowlist endpoint, POST `/v1/organizations/ip_allowlist`, returns it with HTTP status 403. It means that Anthropic sets the organization's IP allowlist, and therefore only Anthropic support can change the list. The error carries `error_code: "ip_allowlist_changes_disabled"` and a `details` object of type `BetaIPAllowlistChangesDisabledErrorDetails`.